Servers at a warehouse-robotics startup pull container images from the company's own registry. An engineer connecting the fleet-status MCP server to claude.ai has just seen cosign print three `Verified` lines and asks what goes onto the host.

Those lines cover the three artifacts of a Claude Enterprise MCP tunnel release: the Helm chart, `tunnel-gateway` and `tunnel-client`. The stack is deployed by the same digests that were verified. With Docker Compose, the image digests go into the `.env` file:

```bash
PROXY_IMAGE=us-docker.pkg.dev/anthropic-public-registry/images/tunnel-gateway@<gateway-digest>
TUNNEL_CLIENT_IMAGE=us-docker.pkg.dev/anthropic-public-registry/images/tunnel-client@<client-digest>
```

Because the startup uses a private registry, the engineer copies the verified release to it. `PROXY_IMAGE` and `TUNNEL_CLIENT_IMAGE` then hold the addresses of the copies in place of the public ones above. Had cosign printed fewer than three `Verified` lines, the release would not be deployed.